**Q: What exception should I catch when a prompt is too small for Claude to cache?**

A: There is none to catch. When a prompt is under the model's minimum cacheable length, the Claude API runs it normally, skips caching even though you set `cache_control`, and reports no error. Detect it from the response's usage instead. In the Python SDK:

```python
print(response.usage.model_dump_json())
```

If `cache_creation_input_tokens` and `cache_read_input_tokens` are both 0, nothing was cached, and a too-short prompt is the likely reason. The Java and PHP SDKs call these fields `cacheCreationInputTokens` and `cacheReadInputTokens`; the C# and Go SDKs call them `CacheCreationInputTokens` and `CacheReadInputTokens`.